Teaching by email over 4-6 weeks takes a suggested 5-8 messages: an introduction, three lessons (foundational, intermediate, advanced), a practical application or exercise, a resource roundup, then graduation and next steps. Prompting an upgrade takes 3-5 messages over 2-3 weeks, moving from a usage milestone or success celebration to a feature gap or limitation being hit, proven upgrade benefits, a limited-time incentive and a direct plan comparison. These are the educational drip and upgrade/upsell templates in the email-sequence skill of Anthropic's Marketing plugin.